Put a decoded v2.0 Microsoft Entra token next to your Anthropic Workload Identity Federation settings and compare two values:

```json
{
  "iss": "https://login.microsoftonline.com/<TENANT_ID>/v2.0",
  "aud": "<APP_ID>"
}
```

Here `<APP_ID>` stands for the client ID of the audience app registration. Both comparisons are exact, and a difference in either makes the exchange for a Claude API access token fail. `iss` is checked against the federation issuer's `issuer_url`, and `aud` against the federation rule's `audience`.